**Why some pushed variables trigger a prompt and others don't**

Priya runs tooling for a logistics company. She added two environment variables to her team's central Claude Code settings. One took effect silently, and the other made developers report a security prompt.

That split is expected with a Claude apps gateway managed policy, which is the block of Claude Code settings under `managed.policies` in `gateway.yaml` that the gateway delivers to matching developers. Because the settings arrive over the network, Claude Code can show a security approval dialog before applying them.

For the policy's `env` block, Claude Code applies some variables with no dialog, such as model selection settings and numeric limits. Other variables can require the developer's approval. A non-empty proxy, base-URL, or `OTEL_EXPORTER_OTLP_ENDPOINT` value always requires it. The dialog names each variable that needs approval, so Priya can ask a developer which name appeared.